Claude for Android can be updated manually in five steps, which may be necessary if the latest features aren't appearing:

1. Open the Google Play Store app.
2. Tap the profile icon at the top right.
3. Tap "Manage apps & device."
4. Under Updates available, tap "See details."
5. Tap "Update" next to Claude for Android.

These steps follow Google's instructions.